A game studio ships Claude Code to its developers through an internal package repository. Dmitri, who runs the repository, turned off background updates, yet several developers are ahead of the packaged version because they upgraded by hand.

He had set `DISABLE_AUTOUPDATER`, which disables only automatic background updates and leaves a manual `claude update` working. The stricter variable is `DISABLE_UPDATES`. Set to `1`, it blocks all Claude Code updates, including manual `claude update` and `claude install`. It is meant for exactly his case: an organization distributes Claude Code through its own channels and users should not self-update.

Dmitri adds it under the `env` key of a settings file, where it applies every time `claude` runs:

```json
{
  "env": {
    "DISABLE_UPDATES": "1"
  }
}
```